**For an eval write-up, I'd like to quote the `thinking` text as Claude's word-for-word reasoning. I ran with `display: "summarized"`. Fair?**

Label it as a summary. On the Claude API, `display: "summarized"` fills the `thinking` field with a condensed version that keeps the key ideas, and a different model writes it. The model that did the reasoning never receives that summary, so the wording you would quote is neither its raw thinking nor something that it read afterward.

The same gap matters if your write-up reports token counts. Output tokens are counted on the full thinking, so the length of the visible summary doesn't tell you how many output tokens the reasoning used.